**Q: We list our MCP servers in `mcp_servers` for the Claude for M365 add-ins on Bedrock. One now returns HTTP 401. What do I change?**

The error "refused the credentials it was sent (HTTP 401)" appears when the add-in connects without a user sign-in and the server rejects it. Look at that server's entry in `mcp_servers`:

- If it has `headers`, confirm that the names and values are still valid on the server.
- If it has no `headers`, add the credential that the server expects in `headers`.
- If users should instead sign in to the server with OAuth, set this on the entry:

```json
"discover": true
```

These steps apply to servers in `mcp_servers`. A server from the Enterprise Admin Console is fixed through its "Headers" and "OAuth" settings.